**Q: I assumed tokens from AKS pods would identify the workload differently from tokens from our VMs, so I planned to match different claims for each. Is that needed for the Claude API?**

No. The identifying claims are the same on both paths. Whether the workload runs on Azure Kubernetes Service (AKS) or on a VM, the token it presents to Anthropic carries your tenant-specific Microsoft Entra issuer and the managed identity's object ID in both `sub` and `oid`.

What differs is how the token is obtained. AKS workloads use Entra Workload Identity. Workloads on VMs, VM Scale Sets, App Service, Functions or Container Apps use a managed identity and request its JSON Web Token (JWT) from the platform's local token endpoint. Either token is then exchanged for an Anthropic access token.